**Get, Update and Archive Service Account**

Get Service Account, Update Service Account and Archive Service Account are three Claude API Organization endpoints that act on a single service account, identified by `service_account_id`. The first retrieves the account with `GET`, the second changes it with `POST` on that same path, and the third archives it with `POST` on an `/archive` subpath. All three require an OAuth access token with the `org:admin` scope and do not accept Admin API keys.

```
GET  /v1/organizations/service_accounts/{service_account_id}
POST /v1/organizations/service_accounts/{service_account_id}
POST /v1/organizations/service_accounts/{service_account_id}/archive
```